GitHub Actions and GitLab CI/CD let Claude review code inside your own CI pipeline. The pipeline's events start the review, for example every pull request or merge request, and it runs on your own CI runners. Anyone with a Claude API key or cloud provider credentials can use this option, on GitHub or GitLab.